A user may want nonprofits or foundations led by women, BIPOC leaders, LGBTQ+ leaders, or people with disabilities. Claude can search on those leadership demographics, and it can equally search by an organization's name, mission, location, work area, or Candid transparency seal (Platinum, Gold, Silver, or Bronze). These lookups run through the organization search of the Candid connector, which is in beta and available to all paid Claude plan users.